**How to fill in the `infrastructure` element of a build plan for the riv2025 coding agent demo**

These steps follow `prompts/BUILD_PLAN_TEMPLATE.md` in anthropics/riv2025-long-horizon-coding-agent-demo, a repository made for AWS re:Invent 2025 that is archived and receives no updates. The `infrastructure` element has three children: `cdk_stack`, `cdk_testing` and `database_design`.

1. **List the AWS resources in `cdk_stack`.** Name the API Gateway type (HTTP API or REST API), the Lambda handlers with their routes, the database resources (DynamoDB tables, GSIs, or RDS instances), any S3 buckets needed beyond the preview bucket, and the IAM roles and policies. The demo's agent turns this text into `infrastructure/lib/{project}-stack.ts`, so give enough detail for the full stack to be implemented from it.

2. **Check the list against the pipeline.** The default pipeline assumes Lambda + API Gateway + DynamoDB. A database such as RDS or Aurora needs VPC configuration in CDK, and compute such as ECS or App Runner needs new deploy workflows.

3. **State what the tests verify in `cdk_testing`.** Cover resource counts ("stack creates 1 HTTP API, 5 Lambda functions"), resource properties ("Lambda runtime is nodejs20.x") and IAM policy assertions. The tests belong in `infrastructure/test/` and use `aws-cdk-lib/assertions`.

4. **Describe the data storage in `database_design`.** For DynamoDB, give the table name, partition key (PK), sort key (SK) and GSIs. For a SQL database, give tables, columns, relationships and indexes. Add the access patterns, meaning how the data will be queried. With DynamoDB single-table design, define PK/SK patterns for each entity, as in the template's example:

```
PK=PROJECT#id, SK=ISSUE#id
```